**For SSH sessions in Claude Desktop on the built-in SSH library, where do my MCP servers run?**

On Mac and Linux hosts, they run on the host. Claude Desktop v5.11492.0 (2026-11-12) changed Code sessions that use the built-in SSH library, including those with `sshTransport` (beta) set to `builtin`. MCP servers defined in `claude_desktop_config.json` began running under Claude Code on the host, which is how they already behaved over OpenSSH. Two consequences came with the move. These servers follow the MCP rules of the host, and they stop when the session stops. If a server acts differently after the update, the host's MCP rules are a reasonable thing to review.